**TODO(workshop-2): the desk's event stream**

TODO(workshop-2) is a stub in `src/app/api/desk/stream/route.ts` of Anthropic's Research Desk workshop app. Completing it means opening the event stream of the head of research's session with the call below, then forwarding each event to the browser as an SSE frame. Its lesson, in the workshop's words, is that "You read a session by streaming its events" in Claude Managed Agents.

```ts
client.beta.sessions.events.stream(...)
```